Searching the client's methods turns up nothing for the endpoint that a developer of a code-review bot wants to call. A first attempt with a separate hand-built HTTP request works, but it skips the retry behavior configured on the bot's Go client.

The Anthropic Go SDK is typed for the documented Claude API, and it can still reach undocumented endpoints. The client has `client.Get`, `client.Post` and methods for other HTTP verbs:

```go
var (
	params map[string]any
	result *http.Response
)
err := client.Post(context.Background(), "/unspecified", params, &result)
if err != nil {
	panic(err)
}
```

Here `/unspecified` stands in for the real path. `RequestOptions` set on the client, such as retries, are respected when these requests are made, so the bot drops its separate HTTP code and sends the call through the client that it has already configured.